A tool doesn't have to be present in the system prompt from the start of a Claude API conversation. It can stay out until tool search returns a `tool_reference` pointing to it, and only then be loaded. That behavior comes from the `defer_loading` property. The wait tool is the only tool that can't use it. On `computer_toolset_20260801` and `browser_toolset_20260801`, the setting goes on each member in the `configs` object instead of on the toolset entry, while an `mcp_toolset` controls deferral through its MCP toolset configuration.